**Where the Sentry × Claude Managed Agents example lives, and why**

Claude Managed Agents is Anthropic's hosted runtime for stateful, tool-using agents. A developer defines an agent and a sandboxed environment once, then runs them in sessions that persist files, tool state and conversation across turns. The Sentry × Claude Managed Agents example, which runs a scheduled triage, used to sit in the anthropics/claude-cookbooks repository under `managed_agents/sentry`. It has since moved to the Claude Quickstarts repository, and its home is now `claude-quickstarts/managed-agents/sentry`.

The reason for the move is the kind of code it is. The Sentry example is a runnable app rather than a notebook, and runnable apps belong in anthropics/claude-quickstarts. Notebook demos stay in claude-cookbooks. One of them is `sre_incident_responder.ipynb`, which puts Managed Agents on the on-call path: a pager alert starts a session, and the agent investigates and opens a PR.

For anyone who set up the old version, the scheduled triage runs the same way after the move. Two things did change. The first is how the vault, environment and agent are defined and created, and the second is how the model is set.

The earlier code can still be read in the history of claude-cookbooks. Its last version there is at commit `a97b9a2`, under `managed_agents/sentry`:

```
https://github.com/anthropics/claude-cookbooks/tree/a97b9a2dc300635f0c26b5e05d0b54bbe0279ee5/managed_agents/sentry
```

The current version is at:

```
https://github.com/anthropics/claude-quickstarts/tree/main/managed-agents/sentry
```